An HTTP status alone does not count as the exact error when a Zoom REST API request fails: Zoom's own error `code` and `message` are wanted with it. Triage also calls for listing the token's current scopes (its OAuth permissions) and checking them against the endpoint. Both requests appear in the "Fast Routing Questions (Ask First)" list of the forum-derived checklist in the rest-api skill of the partner-built Zoom plugin for Claude.